`anthropic_beta_bedrock_memory` is a data source in the Anthropic Terraform provider, whose only official source address is `anthropics/anthropic`. It represents a single memory, meaning a text document kept at a path inside a memory store. The provider is in public beta: it is pre-release software, and Anthropic warns that breaking changes may require updates to a configuration.

```hcl
data "anthropic_beta_bedrock_memory" "example" {
  memory_store_id = "memstore_..."
  memory_id       = "mem_..."
}
```